**Q: Can my app toggle Smart Summary on or off through the Zoom Meeting SDK?**

It can't. According to the meeting-sdk reference in the Zoom plugin (anthropics/knowledge-work-plugins), the Meeting SDK's access to AI Companion is read-only, so an app cannot enable or disable features via the SDK. That covers Smart Summary, which auto-generates a meeting summary, along with the other AI Companion features, Query and Smart Recording. What the app can do is read the current state. On Android, with `aiController` as the meeting's `InMeetingAICompanionController`, that looks like this:

```java
boolean isEnabled = aiController.isAICompanionEnabled();
boolean hasSummary = aiController.isFeatureAvailable(AICompanionFeature.SMART_SUMMARY);
```

Both calls report status and change nothing. Which features are available depends on account and meeting settings.